**Our Compliance API export already pulls sessions from the Claude Science desktop app, so we're capturing all Claude Science activity, right?**

Not anymore. The standalone Claude Science desktop app has closed, and Claude Science (beta) now runs within Claude. An export limited to sessions from the standalone app misses the Claude Science chats that members have in Claude. On Enterprise plans with the Compliance API turned on, those chats come through the same chat endpoints that return any other chat in Claude, so add the chat endpoints to your export. The chat endpoints leave some content out of messages, so check what they omit. Cowork sessions are handled separately, through session transcript retrieval.